Zoom Mail integration has three prerequisites, according to the Zoom Mail reference in the partner-built Zoom plugin for Claude. The account must be Zoom Workplace Pro, Standard Pro, Business or Enterprise. Zoom Mail must be enabled on that account. An OAuth app with mail scopes is also needed. The second requirement differs by plan: Pro accounts have Zoom Mail on by default, whereas Business and Enterprise accounts must enable it.